**What actually happens to my JSON schema after I send it?** *I'm evaluating structured outputs on Claude Fable 5.2 and want to understand the mechanics before I build on it.*

The Claude API turns your schema into a grammar, a compiled form of the schema, and then stores that grammar in a cache. Each distinct schema gets this treatment. It works this way on Claude Mythos Preview and on every model numbered 5.5 or lower, which includes Claude Fable 5.2 and Claude Haiku 5.5.

You see two practical effects. A schema's first request waits for compilation, and later requests with that schema run much faster because the grammar is already cached. The cached grammar lasts for 24 hours from its last use.